**`requestState` and stateless MCP servers**

`requestState` lets a Model Context Protocol server run several elicitation rounds (requests for user input) without remembering anything between them. That is the key takeaway of the multi-round Azure DevOps example in SEP-2322 (Multi Round-Trip Requests, created 2026-02-03): across both rounds the server held no in-memory or persisted state. The accumulated context passed through the client in this field, and any server instance could have handled any individual round. The SEP has Final status, and authoritative requirements live in the current MCP specification.